The scverse quality control guidelines of the single-cell-rna-qc skill (bio-research plugin, Anthropic's knowledge-work-plugins repository) give these gene name patterns for human (Homo sapiens) single-cell RNA-seq data:

```
Mitochondrial genes: MT-*
Ribosomal genes:     RPL*, RPS*
Hemoglobin genes:    HB* (but not HBP1)
```

The mitochondrial prefix is uppercase, as in MT-ND1 and MT-CO1, and both ribosomal prefixes are all uppercase. HBP1 matches the HB prefix, yet the guidelines exclude it from the hemoglobin genes.